A company selling a contract-review tool referred forty law firms to Anthropic so that prompts for those firms would not be stored. Its dashboard pages through the Claude API's list of user profiles every morning, yet no approval information ever appears.

The call is the problem. On Claude Platform, end customers (the vendor's customers) can apply to Anthropic for zero data retention (ZDR) on Covered Models, and the vendor reads the outcome from the user profile it created for each one. The user profiles list call doesn't return the approval status. Each profile has to be retrieved by its ID, as in this Python SDK call:

```python
client = anthropic.Anthropic()

profile = client.user_profiles.retrieve(profile_id)

print(profile.programs)
```

The dashboard should therefore make one retrieve call per law firm and read the data retention exemption status inside `programs`.